Sales reps at a solar installer each work with a proposal-writing agent, and the company's own permissions service lets anyone perform any operation that merely lists things. It seemed harmless when the rule was written. The developer is now preparing an upgrade and assumes that wildcard rules need no attention, because they don't spell out names.

Those rules need a review of their own before moving to self-hosted Claude Managed Agents 0.20.0. This holds when your own authorization service, also called a policy engine, controls access in place of the built-in roles. Release 0.20.0 renames some actions and splits others into narrower ones, so a pattern can grant more than you intend. The installer's rule is a real example: allowing every `list` action lets people read each other's memories in 0.20.0.

Go through each rule that matches actions by a pattern, and update the service before you upgrade the servers.